**The agent as a stored object**

Claude Managed Agents separates configuration from execution. The agent object carries the configuration: in the Ruby SDK, the fields `model`, `system_` and `tools` are set on it. A session is started against an agent, and that agent must already exist. Creating the agent is therefore the required first step.

```ruby
# Setup: runs once
agent = client.beta.agents.create(
  name: "Coding Assistant",
  model: :"claude-opus-5-6",
  system_: "You are a helpful coding assistant."
)
puts agent.id # store this value
```

Being first does not mean being repeated. Agents are persistent, so the ID returned above remains the handle for every later session. A production application makes the create call during setup, saves the ID, and keeps `agents.create` out of the request path, the code that runs for each incoming request.

```ruby
# Request path: runs many times
session = client.beta.sessions.create(
  agent: stored_agent_id,
  environment_id: stored_environment_id,
  title: "Fix failing spec"
)
```

Here `stored_agent_id` and `stored_environment_id` are values the application saved earlier. The `agent` parameter takes the bare ID, as shown, or a typed hash that names a version too: `{type: "agent", id: agent.id, version: agent.version}`.

Sometimes one session needs a different model, system prompt or tool list than its agent defines. The `agent` parameter has a further form for this, called `agent_with_overrides`. Values supplied that way hold for the one session and no other. An occasional variation of this kind is handled with an override on the existing agent, and it gives the request path no reason to call `agents.create`.